The investigation has finished, but when an SIU supervisor checks the run folder, the final referral files she expected aren't there yet.

In the fraud-detection skill of Anthropic's anthropics/healthcare repository, a required step remains, because the workflow's sandbox has no filesystem. The skill tells Claude to save the workflow's return JSON verbatim to `$FRAUD_OUT_DIR/workflow-result.json` with the Write tool, where `FRAUD_OUT_DIR` is the run directory. The result can be 50KB+, so it must not go through a Bash heredoc. Claude then runs:

```bash
export FRAUD_OUT_DIR="<abs path from step 3>"
node "${CLAUDE_PLUGIN_ROOT}/skills/fraud-detection/scripts/apply-stages.js"
```

The script writes `referrals.adjudicated.json`, `referrals.final.json` and the canonical `referrals.json`, which equals the final file. It also writes two sidecar files for the renderers, `source-excerpts.json` and `providers.json`.